**What to write down before defining any tools**

Before a developer writes a schema or a function for a Claude customer support agent, there is an inventory to make: which external tools or APIs should the prompt use? That list is the opening step in adding client-side tool use, the feature through which Claude requests actions that the application then performs. A long list is not required at the outset. Anthropic's car insurance walkthrough begins with one capability, calculating a quote, and gives that single tool the name `get_quote`.